Marisol runs operations for a skincare brand and already uses Claude for planning and drafting. Her orders, stock counts and shipments live in Pipe17, and she keeps switching tabs to copy numbers into the chat. She wants Claude to work with that information directly.

The Pipe17 connector, listed in the Claude marketplace, does this. It gives Claude access to Pipe17 so that a user can search, analyze and act on orders, inventory and fulfillments. The listing describes Pipe17 as "the connected OMS for brands and 3PLs"; OMS stands for order management system, and a 3PL is a third-party logistics provider. Marisol finds the Pipe17 entry in the Claude marketplace, selects Add to Claude, and signs in with her Pipe17 account. After that she can ask Claude about her orders and stock without pasting data by hand.